**Claude sees an MCP server's tools but can't call them**

When an agent built with the Claude Agent SDK knows about a server's tools yet never manages to run them, missing permission is one cause to check. Seeing a tool and being allowed to call it are separate things for Model Context Protocol (MCP) tools, and calling requires an explicit grant. In the Python SDK, the grant can be made through `allowed_tools` (`allowedTools` in TypeScript):

```python
options = ClaudeAgentOptions(
    mcp_servers={
        "claude-code-docs": {
            "type": "http",
            "url": "https://code.claude.com/docs/mcp",
        }
    },
    allowed_tools=["mcp__claude-code-docs__*"],
)
```